A Claude Code session may open normally and then refuse every command that was supposed to run in the sandbox, the isolation layer for Bash commands. One cause is a sandbox that cleared its startup check for platform support and dependencies but failed to initialize after that. Keeping the session alive while refusing those commands is what Claude Code does in this situation when `sandbox.enabled` and `sandbox.failIfUnavailable` are both `true`. The startup exit is tied to failing the check itself.